`memories.create` and `memories.update`, both under `client.beta.memory_stores` in the Claude API Python SDK, point at their targets differently. The first is given a path and makes a new memory there. The second is given the ID of an existing memory, which begins with `mem_`, and mutates that memory. Memories are the text files inside a Claude Managed Agents memory store, a public-beta feature for keeping content across sessions.

| Call | Addressed by |
| --- | --- |
| `memories.create(store_id, path=..., content=...)` | Path |
| `memories.update(mem_id, memory_store_id=..., path=..., content=...)` | `mem_...` ID |